To limit how much a Claude Managed Agents (beta) session may spend, a Rust developer works in two steps. First comes the sum of money, a `BetaMonetaryAmount` with an amount in cents and `BetaCurrency::Usd`. That value is then wrapped by `BetaManagedAgentsBudget::limit` and attached to the session's creation params through the `.budget(...)` method.

```rust
let cap = BetaMonetaryAmount::builder()
    .amount("2500") // $25.00
    .currency(BetaCurrency::Usd)
    .build();
let params = SessionCreateParams::builder()
    .agent(&agent_id)
    .environment_id(&environment_id)
    .build()
    .budget(BetaManagedAgentsBudget::limit(cap));
let session = client.beta().sessions().create(params).await?;
```